Keyword search in the Claude Cookbook's contextual retrieval guide (September 13, 2024) needs two kinds of Elasticsearch field: text to match against and identifiers that say which chunk was hit. The text side is `content` and `contextualized_content`, each declared as `{"type": "text", "analyzer": "english"}`. On the identifier side, `doc_id` and `chunk_id` are `{"type": "keyword", "index": False}`, while `original_index` is `{"type": "integer", "index": False}`. These declarations form the `mappings` of the index that the Python class `ElasticsearchBM25` creates for Contextual BM25, meaning BM25 keyword ranking over chunks plus their context.